**Installing the Claude app in Slack**

The Claude app in Slack is added to a workspace by a Slack admin in three steps:

1. Open the Claude app's listing in the Slack App Marketplace.
2. Select **Add to Slack**, then review and approve the app for the organization.
3. Deploy it org-wide or to specific workspaces.

The app must be in place before the Slack connector, a claude.ai feature on Team and Enterprise plans that searches Slack, is enabled. Making Claude answer in the workspace is done by setting up Claude Tag.